**What exact string goes in `betas` for context editing?**

Use `context-management-2025-06-27`. Context editing on the Claude API is a beta feature, and that beta header is what enables it on a request. The beta covers two kinds of clearing: tool result clearing and thinking block clearing. In the Python SDK, the header goes in the `betas` list:

```python
response = client.beta.messages.create(
    model="claude-opus-5-6",
    max_tokens=4096,
    messages=[{"role": "user", "content": "Find recent news on battery research"}],
    tools=[{"type": "web_search_20250305", "name": "web_search"}],
    betas=["context-management-2025-06-27"],
    context_management={"edits": [{"type": "clear_tool_uses_20250919"}]},
)
```

That request turns on tool result clearing for Claude Opus 5.6 with default settings. Thinking block clearing is enabled with the same header.